A procurement analyst at a hospital group receives a request from the security team to buy a tool she has never heard of, and before routing it she wants to know what category it belongs in and which larger system it plugs into. The tool is Tenable Hexa AI. It is the agentic AI engine of the Tenable One Exposure Management Platform, so it is the part of that platform that runs AI agents. On Claude Marketplace it appears under the heading "AI-powered Exposure Management" and is marked "Powered by Claude." For her records, she can file it as an exposure management product whose AI engine runs on Claude, sitting inside the Tenable One platform, and note Claude Marketplace as the place where it is listed.